**Worked example: mapping a table corner back onto an A4 scan (Python)**

A 1075x1520 scan of an A4 page goes to a standard-resolution-tier Claude model, which reports a table corner at (462, 653.5). That point belongs to the resized image Claude processed. The Python helpers below recover the resized dimensions and convert the point to relative coordinates in [0, 1].

```python
import math

def count_image_tokens(width, height):
    return math.ceil(width / 28) * math.ceil(height / 28)

def resized_size(width, height, max_edge=1568, max_tokens=1568):
    def fits(w, h):
        return (math.ceil(w / 28) * 28 <= max_edge
                and math.ceil(h / 28) * 28 <= max_edge
                and count_image_tokens(w, h) <= max_tokens)
    if fits(width, height):
        return (width, height)
    if height > width:
        resized_h, resized_w = resized_size(height, width, max_edge, max_tokens)
        return (resized_w, resized_h)
    aspect_ratio = width / height
    lo, hi = 1, width
    while lo + 1 < hi:
        mid = (lo + hi) // 2
        if fits(mid, max(round(mid / aspect_ratio), 1)):
            lo = mid
        else:
            hi = mid
    return (lo, max(round(lo / aspect_ratio), 1))

def to_relative_coordinates(x, y, original_width, original_height,
                            max_edge=1568, max_tokens=1568):
    resized_w, resized_h = resized_size(
        original_width, original_height, max_edge, max_tokens)
    return (x / resized_w, y / resized_h)

rel_x, rel_y = to_relative_coordinates(462, 653.5, 1075, 1520)
print((rel_x * 1075, rel_y * 1520))  # (537.5, 760.0)
```

The arguments 1075 and 1520 are the dimensions of the uploaded file. With the standard-tier defaults, `resized_size` yields 924x1307. Dividing 462 by 924 and 653.5 by 1307 gives 0.5 on both axes, so the corner sits at the center of the page, and multiplying by the original size gives (537.5, 760.0).

No offset term appears in the arithmetic. Claude adds padding only along the bottom and right edges, which leaves the top-left origin in place, so one linear scale for each axis does the job.

The relative pair (0.5, 0.5) is reusable. Multiply it by the width and height of whichever surface the application acts on, whether that is the uploaded image, a full-resolution scan of the same page, or a screen.